**Binding Ctrl+I, Ctrl+M or Ctrl+[ in Claude Code**

*I wanted Ctrl+I for one action and Tab for another in Claude Code. Surely they're two separate keys?*

To Claude Code they are the same input. It always receives Ctrl+I as Tab, which is why Ctrl+I is a reserved shortcut that `~/.claude/keybindings.json` cannot rebind. Two other combinations share this behavior: Ctrl+M always arrives as Enter, and Ctrl+[ always arrives as Escape, so neither can be given an action of its own.

There is one version condition. If your terminal uses the Kitty keyboard protocol, Claude Code needs to be v2.1.242 or later for Ctrl+[ to be received as Escape. For your second action, choose a combination that isn't reserved.